OpenTelemetry, the vendor-neutral tracing standard that most observability platforms support, reaches seven platforms for Claude, and they fall into two groups. The first group covers both the Messages API and Managed Agents: the Claude API, Claude Platform on AWS, and Claude Models on Google Cloud (Anthropic managed). The second group lists the Messages API only: Amazon Bedrock, Amazon Bedrock (bedrock-runtime), Claude Models on Google Cloud (Google managed), and Microsoft Foundry. Within either group, each listed API is available on all models.